**I've got a recording ID from Zoom Contact Center. Am I right that I can delete it by that ID alone, with no queue or engagement in the path?**

Right. DELETE `/contact_center/recordings/{recordingId}` deletes one recording, and the recording ID is the only variable in that path. Its operation ID is `deleteRecording`. To list recordings, call GET `/contact_center/recordings`, whose operation ID is `listRecordings`.

```
GET    /contact_center/recordings
DELETE /contact_center/recordings/{recordingId}
```

Both operations appear under the Recordings tag in the Contact Center API reference of the partner-built Zoom plugin for Claude, and both use the base URL `https://api.zoom.us/v2`.